Priya maintains a custom skill that her investment team uses with Claude to review financial statements. A custom skill is a package of an organization's own workflows and domain knowledge for Claude. An analyst spots a weak threshold in one script, and Priya wonders whether she must upload the whole thing again under a new name.

She does not need a second skill, because custom skills support versions. The Claude Cookbook notebook "Building custom Skills for Claude" (published October 15, 2025) follows three steps:

1. **Enhance:** edit the files in the skill's local directory, for example `interpret_ratios.py` in `analyzing-financial-statements`.
2. **Create a version:** upload that directory as a new version of the same skill ID with `client.skills.versions.create` in the Anthropic Python SDK.
3. **Test:** send Claude a prompt that uses the change.

Versioning maintains the skill's history and enables rollback.